`/commercial-legal:customize` is a skill in the commercial-legal plugin (also called the Commercial Counsel plugin) of Anthropic's claude-for-legal GitHub repository. It guides a user through changing one thing in their commercial contracts practice profile, the team configuration first written by the plugin's cold-start interview. The user does not have to repeat that whole interview or edit YAML by hand. The command takes one argument, which can be a section name or a description of the change, as its argument hint shows:

```yaml
name: customize
argument-hint: "[section name, or describe what you want to change]"
```